The agent portal of the Zoom Cobrowse SDK, when embedded as a Zoom-hosted iframe, has a user interface that cannot be customized. The get-started guide in the Zoom plugin (anthropics/knowledge-work-plugins) directs developers who want a custom UI to npm integration with BYOP mode. BYOP stands for Bring Your Own PIN, the mode in which the app supplies its own PIN code instead of the one that Zoom generates.